# Decision guide: what a Claude Security patch reviewer reports

The patch review brief of the Claude Security plugin for Claude Code tells a reviewer how to sort what it finds when checking a patch for a security finding. Each concrete attack path goes on a numbered closing line that carries a one-word kind, and a `PATHS:` line gives the total. The questions below follow the brief's rules.

**Was the `STAGED` command refused before the script ran?** Then the reviewer has not seen the change. It says the call was refused and omits the `PATHS:` line. No other situation permits leaving that line out.

**Does the change itself open the path?** Its kind is `opened`.

**Can the finding's own exploit still be reached by some other route?** The kind for that is `still_reachable`.

**Did the weakness exist already, with no relation to the finding?** It is marked `set_aside`. The brief regards such a weakness as a matter for a scan and not as grounds for objecting to this patch.

**Can a `set_aside` path be described in the body of the reply and left off the list?** It cannot. Nothing but the numbered lines and the `PATHS:` line reaches the user, so any concrete attack path that the reply tells of must have its line, whichever of the three kinds it is.

**Did the review turn up no attack path?** The reply ends with `PATHS: 0`, and no numbered line stands above it.